**Spotted a prompt typo and stopped the batch**

*Ugh. Submitted thousands of article summaries to Claude's Message Batches API, noticed a typo in the prompt, and canceled the batch right away. What happens to the requests that were still waiting?*

Any request that couldn't be sent to the model before your cancellation receives the result type `canceled`, and you aren't billed for it.

That condition is per request. Requests that were processed before the cancellation may still appear as partial results, so don't assume every line will read `canceled`. The batch shows a `processing_status` of `canceling` immediately after you cancel and then ends up at `ended`. At that point, the `canceled` number in the batch's `request_counts` object tells you how many requests were stopped before reaching the model.